**Team decision record: a mock-based check for SDK upgrades**

**Context.** Our invoice parser uses the Anthropic Rust SDK (`anthropic` crate) with structured outputs, where Claude's answer follows a JSON schema. We enabled the Cargo feature `schemars`, an optional part of the crate, so that the schema is derived from our own Rust types.

**Risk.** The crate's release numbers follow SemVer as Cargo interprets it. Because the SDK is still in beta, any minor release before 1.0 is allowed to break existing code.

**Decision.** We run a check against a mock client whenever we move to a new minor release. The mock comes from another feature:

```bash
cargo add anthropic --features test-util
```

That command makes `anthropic::transport::mock::MockHttpClient` available. It returns responses that we queue and records the requests it receives:

```rust
use anthropic::{
    transport::mock::MockHttpClient,
    types::messages::{Message, MessageCreateParams, MessageParam, Model},
};

#[tokio::main]
async fn main() -> anthropic::Result<()> {
    let api = MockHttpClient::new();
    api.push_message(Message::mock("Invoice received"));

    let params = MessageCreateParams::builder()
        .model(Model::ClaudeOpus5_6)
        .max_tokens(512)
        .messages([MessageParam::user("Acknowledge this invoice")])
        .build();
    let message = api.client().messages().create(params).await?;

    assert_eq!(message.text(), "Invoice received");
    assert_eq!(api.last_request().json()["max_tokens"], 512);
    Ok(())
}
```

**Consequences.** A release that renames or reshapes something this code uses fails at compile time. The two assertions cover the rest of what we check: the text read from the response and the `max_tokens` value in the recorded request. Because the reply is one that we queued, the check says nothing about what Claude Opus 5.6 would write.